**A second opinion on where a topic belongs**

Suppose a macroeconomics teacher is unsure about the placement of AD-AS equilibrium and wants to know its prerequisites, the later material it opens up, and how Mankiw and Blanchard sequence it. All of that appears in a detail panel for the topic, which lets the teacher compare a personal choice against standard textbook practice. The panel opens on a click of any topic in the dependency graph Claude generates from an attached syllabus.